In a tool-using task, the space left in the context window shrinks as the work proceeds. Claude Haiku 4.5 and Claude Sonnet 4.5 do not have to guess how much remains, because the Claude API hands them a fresh count following every tool call. Your application sends nothing to make this happen. The count arrives in a `<system_warning>` tag that the API adds:

```xml
<system_warning>Token usage: 35000/200000; 165000 remaining</system_warning>
```

The feature is called context awareness, and other models never receive the tag. Sonnet 4.5 has been retired on Anthropic-operated platforms; partner-operated platforms decide their own retirement timing.